A command like `cat pdf-processing/SKILL.md` is all it takes for Claude to open a Skill's instructions, since the Skill is a directory on a virtual machine and the command is ordinary bash. Besides bash, Claude has filesystem access and the ability to execute code there. The setting that provides these capabilities is a code execution environment, and it is where Agent Skills, the modular packages of instructions, metadata and optional resources on Claude Platform, run.